Hana tests her Claude Code plugin by typing prompts into a long-running conversation. She suspects earlier messages are coloring the answers, and one test wandered on until she stopped it herself.

`claude plugin eval`, available in Claude Code v2.1.269 or later, avoids both problems. For each run of a test case, it starts a fresh, isolated, non-interactive Claude Code session with the plugin loaded. It sends the case's prompt and lets Claude work until Claude finishes or hits the case's turn limit or time limit.

The case's graders, which are pass/fail checks, take over next. Each one examines the final reply, the transcript, or a file Claude created, and passes or fails. Hana can therefore check what Claude said, what it did along the way, or what it wrote. She starts the suite with `claude plugin eval .` from the plugin root.